**After we moved to an allowlist, our approved site opens fine but the embedded video and the login box are blank. Any idea why?**

Those elements are probably frames served from other sites. When `builtinBrowserDefaultDomainPolicy` is `block` in Claude Desktop on third-party (3P), the built-in browser loads a frame only if its site is one that the policy allows. Approving the outer page doesn't approve what it embeds. Find the sites that your allowed pages pull into frames, such as the video player's site or the sign-in form's site, and add each one to `builtinBrowserAllowedDomains`, the list of sites permitted under `block`.